**I tested my Skill on claude.ai and it reached the web. Safe to promise that to users?**

*It downloaded a file just fine for me, so I was about to write "fetches data online" in the release blurb.*

Your test shows only what your own settings allow. On claude.ai, network access for Agent Skills varies: user or admin settings determine whether a Skill has full access, partial access or none. Someone else may run the same Skill under stricter settings, where the download is blocked. Treat connectivity on claude.ai as unknown when you design the Skill, and tell users that the online step depends on their settings. The support article "Create and edit files with Claude" gives more detail on those network settings.